# Questions and answers: fields added and retired in the Anthropic Go SDK, September 2026

**What replaced `relationship` on user profiles?**
`access_type` did. Version 1.69.0 (2026-09-01) of the Anthropic Go SDK removed `relationship` from beta user profiles and introduced `external_user_onboarded_at`. Two later releases built on that: 1.72.0 (2026-09-10) supplied `external_user_details` and the beta value `user-profiles-2026-09-04`, and 1.73.0 (2026-09-15) gave the user profiles methods a `workspace_id` parameter.

**Was `group_type` removed from rate limits in the same way?**
No. Version 1.74.0 (2026-09-18) deprecated `group_type` while adding `group`, which carries `display_name`. Workspace rate limits then gained `include_inherited` and `source` in 1.76.0 (2026-09-28).

**Where did cache diagnostics end up?**
They reached general availability in 1.76.0 under the name `diagnostics`, present on both `Message` and `MessageCreateParams`.

**Did compaction ship as generally available too?**
It did not in 1.73.0, which added the `compaction` parameter and signed compaction blocks as beta features. A related method, `CompactBeforeNextTurn()`, joined the tool runner in 1.74.0.

**What changed on `Tunnel`?**
In the Model Context Protocol (MCP) tunnels beta, 1.77.0 (2026-09-30) added a `transport` object to `Tunnel`. The object is read-only, so code inspects it and does not set it.

**Which call returns the tunnel's relay `token`?**
The create call does. Version 1.77.0 put the one-time relay `token` in the create response, so that response is where a program reads it.